**I assumed Claude Academy's "Building with the Claude API" course was lessons only, with nothing to test you and nothing to show for finishing. Is that right?**

No, on both counts. "Building with the Claude API" on Claude Academy has 8 quizzes in total, and that number includes the Final Assessment. The other seven close the modules on accessing Claude with the API, prompt evaluation, prompt engineering techniques, tool use, features of Claude, Model Context Protocol, and agents and workflows. As for something to show, the course outline lists a completion badge at the very end, after the Final Assessment.